**A refusal that the server never retried**

A Claude API application with fallback in place receives `stop_reason` equal to `refusal`, and no other model was tried. One thing to inspect is the refusal's category, found in `stop_details.category`. Certain categories are never retried by the server-side mechanism, so the refusal is handed back. Developers should retry on another model in their own code only where the category allows it. This behavior is the category exclusion of server-side fallback.